Sanjay Agarwal's team writes services in several programming languages, and he wonders whether one tool can review all of their pull requests without burying developers in alerts. The README of the claude-code-security-review GitHub Action, from Anthropic, lists six features that bear on his question.

The analysis is AI-powered and relies on Claude's reasoning. Scanning is diff-aware: on a pull request, only the files that changed are analyzed. Security findings are posted automatically as PR comments. The action aims to understand what code means instead of only matching patterns. It is described as language agnostic, so it works with any programming language. Finally, it filters out false positives, reports that turn out not to be real problems, to cut noise. For Sanjay, the language support covers his mixed codebase, and the filtering addresses his worry about alert volume.